**Every Claude example in PHP has things like `maxTokens: 1024` inside the call. Is that just a style preference I can skip?**

It is more than style. That syntax is PHP's named parameters, and the Anthropic PHP SDK uses them to specify optional arguments. The rule is that any parameter with a default value must be set by name.

A call to Claude Opus 5.6 through the SDK is written this way:

```php
use Anthropic\Messages\Model;

$message = $client->messages->create(
    maxTokens: 1024,
    messages: [['role' => 'user', 'content' => 'Name three PHP frameworks.']],
    model: Model::CLAUDE_OPUS_5_6,
);
```

The same named style appears elsewhere in the library, for example in `RequestOptions::with(maxRetries: 5)`, which sets a retry count.